**Stopping a busy agent so that its session can be removed**

An operator who notices an agent working on the wrong task may want its session gone immediately. Claude Managed Agents (beta) doesn't allow archiving or deleting while the agent is actively executing. The agent has to stop first, and the session has to settle into `idle` before either call is made. The event that starts this is `user.interrupt`, and it is sent alone. Open workflow runs need separate handling, because they outlast an interrupt and can make the later archive or delete fail with a 400 error.